"Do I send the question first, or start listening first?" asks a developer whose theatre box-office agent checks seats through the venue's own functions. His first version posts the customer's message and only afterwards connects to hear the agent's requests.

With Claude Managed Agents, a streaming loop that handles custom tools uses the opposite order. Custom tools are functions the client runs when the agent asks. The client opens the event stream, sends the `user.message` while the stream is live, and then reads events with `for await`. In the TypeScript SDK:

```typescript
const stream = await client.beta.sessions.events.stream(session.id);
await client.beta.sessions.events.send(session.id, {
  events: [{ type: "user.message", content: [{ type: "text", text: "Two seats for Friday?" }] }],
});

for await (const event of stream) {
  console.log(event.type);
}
```

A stream can fail, or end without an error before the turn is over, so the client reconnects until it reads the status that ends the turn.